**Does a downloaded report travel to Anthropic?**

When Claude clicks a link that downloads a report, the file itself lands in your environment and stays there, along with the browser session and any files uploaded to sites. The picture changes for whatever your code passes back to the model. A screenshot of the page, its text or the state of open tabs is API request content, governed by the standard retention policy or a zero data retention arrangement. This split is how data flows in the browser use tool, `browser_toolset_20260801`.